# Choosing how to view parallel sessions in the Claude Desktop Code tab

Every session in the Code tab of Claude Desktop is a separate conversation with its own context, and several can run at the same time. Pick the arrangement that matches what you need.

**You have a new, unrelated task.** Start a session with **New session** or **+ New** in the sidebar. The shortcut is Cmd+N on macOS and Ctrl+N on Windows.

**You look at one session at a time.** Stay in a single view and switch with Ctrl+Tab or Ctrl+Shift+Tab.

**You want two sessions next to each other.** Use split view: Option-click (macOS) or Alt-click (Windows) a session in the sidebar, or right-click it and pick **Open in**, then **Split view**. The dimmed pane is the one without focus, since focus follows the pane you most recently opened or clicked. Click a pane first, then a sidebar session, to replace what that pane shows. Cmd+Ctrl+W on macOS or Ctrl+Alt+W on Windows pulls the focused session out.

**You want a session to stand apart.** Cmd-click (macOS) or Ctrl-click (Windows) it, or right-click and pick **Open in**, then **New window**.

**You'd rather have Claude open it.** A local session in Claude Desktop v8.23656.0 or later can put another local or SSH session in split view on request. Whether you see an approval card depends on the case:

| Session being opened | Approval card |
| :- | :- |
| Started from this one, like a suggested task | Usually none, unless this session is in Plan |
| Any other, with this session in Auto or Bypass permissions | Usually none, with exceptions such as Auto here and Bypass permissions there |
| Any other, in remaining permission modes | Shown first |